Five Zoom Rooms API calls cover the management of workspace assets. Creating an asset is `POST /workspaces/assets`, and retrieving all of them is `GET /workspaces/assets`. Reading, editing and deleting one asset are the GET, PATCH and DELETE methods on `/workspaces/assets/{assetId}`. They belong to the Workspaces tag and are recorded in `rooms.md`, the Rooms reference in the rest-api skill of the partner-built Zoom plugin in anthropics/knowledge-work-plugins.